**Q: I added `--request-timeout` to the `kubectl` calls in my Claude Code `spawn-runner` hook, and now they try to connect to `localhost:8080`. What happened?**

In a pod with no kubeconfig file, `--request-timeout` makes `kubectl` ignore the pod's service account and connect to `localhost:8080`. Remove the flag there.

To limit how long the commands run in `spawn-runner`, the hook that starts on-demand self-hosted runners, start them with `timeout`. Turn its exit status 124 into exit 1 so that the session retries. The egress policy check used with the self-hosted Agent Proxy (public beta) is bounded this way, and it exits 1 on a failure or a timeout:

```bash
timeout 10 kubectl -n claude-runners get networkpolicy claude-runner-egress >/dev/null || { echo 'egress policy check failed or timed out' >&2; exit 1; }
```